# Five tempting moves to avoid with an EFS bucket

Each of these looks reasonable while troubleshooting customer-owned storage on Amazon S3 for Enterprise Frontier Safeguards (EFS, in beta).

**1. Saving repeatedly with a fixed-name bucket.** Suppose that a bucket is selected under **Safety Case and Transcript storage**, the save fails, no checks are listed, and Human Review isn't mentioned. Handle it as a refusal under that setting. Roles with fixed names, like `anthropic-efs-ingest`, mean that the bucket can't receive Transcripts and Safety Cases, however often you retry.

**2. Upgrading that bucket with the setup file.** Leave its setup alone. Change to a new bucket, and select it under **Sealed Safety Data storage** as well as **Safety Case and Transcript storage** before you save. Claude Platform on AWS customers ask their Anthropic account team first.

**3. Running a file with fixed role names.** If the dialog hands you one, contact the account team instead.

The last two concern "Anthropic could not assume the verify role" in **Test setup** after you changed `RoleDigest` in the CloudFormation command.

**4. Redeploying without reading the stack.** Look at the successful stack's **Created time** and its `BucketName` output. A stack that predates your first deploy for this bucket, yet shows this bucket, is another bucket's stack that your deploy changed. Run nothing more, and contact the account team at once. An older stack showing a different bucket stays as it is while you run the dialog's command for yours.

**5. Assuming that deleting the stack cleans up everything.** Deletion is the right step when **Created time** matches your first deploy for this bucket, but the bucket and KMS key survive it. Delete the unused bucket and any failed stack with the name in the dialog's command, then run that command with the dialog's file.